## When the browser runs on someone else's infrastructure

If your upload directories cannot be mounted into the browser's environment, uploading by path needs different handling: reject path-based `file_upload` calls in favor of `document_ids`, or perform the path check on the machine where the browser actually runs. Network limits and isolation are out of your hands too. They belong to the provider, and any request your driver fails to intercept can go anywhere the provider's network reaches. These conditions describe a hosted browser driven by `browser_toolset_20260801`, the beta browser toolset in the Anthropic TypeScript SDK.